A build engineer runs an agent as part of continuous integration. She wants it to follow the settings that the team committed to the repository and the project's CLAUDE.md instructions, but not anyone's personal settings left on the build machine.

The TypeScript Agent SDK lets her name just the sources she wants in the `settingSources` option of `query()`, choosing among `"user"`, `"project"` and `"local"`.

```typescript
import { query } from "@anthropic-ai/claude-agent-sdk";

const result = query({
  prompt: "Run CI checks",
  options: {
    settingSources: ["project"]
  }
});
```

Of the three settings files, this call loads only `.claude/settings.json`, the shared and version-controlled one, and ignores user and local settings. The same entry meets her second need, since loading CLAUDE.md project instructions requires `"project"` in `settingSources`.